How far along is the graded report? A Claude Managed Agents (beta) client can get the answer pushed to it or go and ask. If it is already consuming the event stream, the verdict on the outcome (the rubric-graded goal) arrives as a `span.outcome_evaluation_end` event. If it holds no open stream, it can retrieve the session and find the outcome's ID and result under `outcome_evaluations`. Either route is a supported way of checking status.